The general counsel's chief of staff faces two complaints: her trial group feels watched by a weekly meeting, and the other lawyers doubt the tool helps. Anthropic's guide "Deploying Claude across your organization" addresses both for the Pilot phase of Claude Cowork, Months 2-3. Weekly check-ins, it says, are "not to micromanage"; pilot teams surface edge cases fast, and hearing about them while they are fresh lets the organization act before a broader rollout. For the doubters, it encourages champions, the early adopters leading the pilot, to show the impact live with their teams. Its example is a legal team watching a four-hour contract review happen in forty-five minutes on a real contract they recognize, after which, the guide says, they become champions too.